**I deleted `claude-lock.json` while cleaning up the Sentry autofix quickstart, and now startup complains. I assume rerunning the setup script gets me going again?**

Yes, running `./agents/setup.sh` is the fix. The Sentry autofix quickstart for Claude Managed Agents reports that `claude-lock.json` is missing or has no agent in two cases: the setup script has never run in that directory, or the lockfile was deleted, as happened to you. There is one piece of cleanup to remember. If the resources from your earlier setup still exist, `ant apply` would create new ones alongside them, so archive the old resources in the Console.